Two paths lead to running a custom tool for Claude Managed Agents (beta), and both end with the same final test. Either the call was cleared outright, or it needed approval and your application granted it, as in this Python SDK example:

```python
client.beta.sessions.events.send(
    "sesn_011CZkZAtmR3yMPDzynEDxu7",
    events=[
        {
            "type": "user.tool_confirmation",
            "tool_use_id": "sevt_011CZkZbMpR8aS3Wtv5Yq2Ln",
            "result": "allow",
        },
    ],
)
```

The final test is whether the call is still open, since an interrupt, for example, can close it first, and closed calls get skipped. These paths correspond to `allow` and an approved `ask` in the call's `evaluated_permission` value.